At a design software company on the Team plan, an Owner named Gustav has noticed that members each start their browser-based coding work in setups of their own. He wants everyone's new work to begin in the setups that the whole company shares. On Team and Enterprise plans, Owners can turn off personal cloud environments in Claude Code on the web. Once they are off, members can start new sessions only in environments shared with the organization. Gustav qualifies on both counts, since he holds the Owner role and his company is on one of the two plans, so he turns personal cloud environments off. The control shipped the week of December 14–18, 2026.